# Runbook: a customer's token was pasted into a shared log

**Scope:** Claude Platform OAuth (Beta Service; it might not be suitable for production use).

**1. Find out which scope the customer approved.** Normally, revoking a single access token or refresh token ends its whole connection along with every other token of that connection. An access token from a connection approved with the deprecated `org:billing_attribution` scope is different: revoking it ends that token and leaves the connection in place.

**2. Pick exactly one target parameter.**

- `token`: the exposed value itself.
- `connection_id`: an `ocon_` ID, which ends that one connection.
- `user_profile_id`: a `uprof_` ID, which ends every connection your app has on that user profile.

To close a deprecated-scope connection, use one of the two IDs.

**3. Send the request** with client authentication in the body:

```bash
curl -X POST https://auth.claude.com/v1/oauth/revoke \
  -H "Content-Type: application/x-www-form-urlencoded" \
  --data-urlencode "client_id=$CLIENT_ID" \
  --data-urlencode "client_assertion_type=urn:ietf:params:oauth:client-assertion-type:jwt-bearer" \
  --data-urlencode "client_assertion=$ASSERTION" \
  --data-urlencode "token=$EXPOSED_TOKEN"
```

Adding `token_type_hint` does nothing, because `auth.claude.com` accepts the parameter and ignores it.

**4. Read the body as well as the status.** HTTP 200 arrives with the connections that ended:

```json
{"revoked_connection_ids": ["ocon_01HV9Z"]}
```

An empty array has several possible causes, and the response names none of them: the token or ID is unknown or belongs to another app, the connection had already ended, or a token ended without a connection ending.

**5. Expect billed traffic to stop.** With the connection gone, its tokens no longer work, and the Claude API rejects requests that bill this customer with `user_profile_billing_not_authorized`. One caveat applies to deprecated-scope connections: their access token might remain usable until it expires, even after the connection ends.